Refactoring Rust code, formatting it with rustfmt, and navigating through .rs files are three jobs that Claude Code can handle with help from the official Rust language server. Support for all three, with the rustfmt formatting integrated, comes from the plugin that the Claude plugin marketplace lists as Rust Analyzer LSP.